**`api_key` versus `api-key`**

Suppose one tool sends `api_key` in a query string and another sends `api-key`. Claude Code's self-hosted Agent Proxy treats those as two names, so masking both in Anthropic's request check requires both entries in `SELF_HOSTED_AGENT_PROXY_REDACT_QUERY_KEYS`. Capitalization needs no extra entries: `API_KEY` matches a listed `api_key`, since the proxy ignores letter case when comparing names. The same case rule holds for header names in `SELF_HOSTED_AGENT_PROXY_REDACT_HEADERS` and `SELF_HOSTED_AGENT_PROXY_STRIP_HEADERS`.